How elaborate should the division of eval cases be before tuning a Claude app? It should be no more elaborate than it takes to trust a score on cases the analyzer, which reads transcripts to propose changes, has not seen. The answer shifts with the number of cases available: a small set may be unable to spare any, while about 150 or more can optionally afford a third slice. The `/claude-api hillclimb` workflow states this as choosing the lightest split structure that gives a held-out number one can rely on.